# How to check a customer's eligibility for Enterprise Frontier Safeguards

These steps are for a platform on Claude Platform that onboards its customers to Enterprise Frontier Safeguards (EFS) by matching them against Anthropic's eligibility list.

**1. Get the newest list.** You receive access once your platform is approved and has accepted the EFS terms. Fetch each version of the list once, using the same requests as for zero data retention (ZDR), and keep its ID.

**2. Confirm the direct agreement.** Eligibility is open only to a customer who has a direct agreement with you. Anyone else is handled as a customer without EFS, so there is nothing to match for them.

**3. Apply your own approved criteria.** If Anthropic approved eligibility criteria for you in writing, run them ahead of the list.

**4. Match on your own systems.** Run the matching script from your Anthropic account team, or implement the rules from its instructions in your own tools. Either way, neither your customer list nor any customer's name is sent to Anthropic by the check.

**5. Act on the result.** For a customer with a direct agreement, two outcomes are possible:

| Result | Meaning | Next action |
| --- | --- | --- |
| On the list | Eligible, with nothing to complete with Anthropic | Mark their user profile as eligible |
| Not on the list | Not approved yet | Ask your account team, and serve them as a customer without EFS until Anthropic approves them |

**6. Keep the list contained.** Your Agreement with Anthropic makes the list confidential. Checking eligibility is its only permitted use, and the only people who may see it are those inside your organization who need it for that work.